**Q: For a routing workflow, I figured I'd ask Claude to pick the category and write the content in a single request. Is that how it works?**

No, a routing workflow uses two separate calls to Claude.

1. **Categorization.** The first call sends the user's input along with a categorization prompt that asks Claude to classify the content type.
2. **Specialized processing.** The second call uses the specialized prompt matching that category to generate the actual content.

Your application sits between the two calls. It reads the category that Claude returned and selects the appropriate prompt. In a video script tool, the first call might return "Educational", and the second call would then carry the educational script prompt with the user's topic filled in.